Adspirer Ads & Performance Marketing Agent, a plugin on the Claude marketplace, leaves strategy and approval with the person using it, according to its listing. The wording is: "You set the strategy and approve the moves — new campaigns start paused, so nothing goes live without you." A campaign that Adspirer creates therefore begins in a paused state.